TwinMind, an AI meeting memory app in the Claude marketplace, claims in its listing that it differs from reactive AI tools. The stated difference is that TwinMind builds a persistent memory of a user's work conversations. As a result, the listing says, Claude has the context of what was said, decided and promised, and the user does not have to re-explain anything.